Olu has updated every laptop and is ready to point Claude Desktop away from his company's cloud provider and toward Claude Enterprise for all staff. A sales manager mentions the pitch decks she built in the app, and a security colleague asks whether the existing restrictions carry over.

Both questions belong before the configuration change. Cloud provider controls don't apply in Claude Enterprise, so Olu has to replace the ones that stop applying. If he set `allowedWorkspaceFolders`, he also checks that list. Unlike most cloud provider keys, it still applies in Claude Enterprise when it sits in the policy or profile, and it limits which folders the migration brings. Since Olu is moving everyone, instead of letting users switch between the two at sign-in, the sales manager and her colleagues should export the designs and slide decks they need to files before the switch.